Instead of saving Claude's output, a hiking app's developer stored only the ID of each bulk job. The plan was to fetch the trail descriptions from Claude Platform again whenever the editorial team reached them, which can be six weeks later in the off-season.

That plan doesn't hold for the Message Batches API, which runs Messages API requests asynchronously. Results are available for 29 days, and the period is counted from the batch's creation, not from the moment it finishes or is first read. A six-week review delay falls outside that window.

The fix is to copy results into the app's own database once the batch has ended. In TypeScript, `saveResult` is the app's own function:

```typescript
for await (const result of await client.messages.batches.results(
  messageBatch.id,
)) {
  await saveResult(result.custom_id, result.result);
}
```

Editors then work from the stored copy at their own pace.